Because a Zoom App can run in the main client and in a meeting simultaneously, its code needs a way to tell the two instances apart. The app communication example in the Zoom plugin's zoom-apps-sdk skill includes `'getRunningContext'` among the capabilities passed to `zoomSdk.config()` and keeps the returned object as `config`. It then branches on `'inMainClient'` or `'inMeeting'` by reading `config.runningContext`:

```javascript
// Running in inMeeting context
if (config.runningContext === 'inMeeting') {
  await zoomSdk.connect();
}
```